# How to Check Your Deal Desk Work Against the Solution

Deal Desk is the Claude Managed Agents workshop app in Anthropic's anthropics/cwc-workshops repository. You fill in stubbed route handlers in `starter/`, and when you get stuck, the `solution/` directory holds the finished reference: the same Next.js app with all handlers in `app/api/` implemented.

1. **Start the reference app.** In `solution/`, install dependencies and launch the development server, then open http://localhost:3000.

   ```bash
   bun install && bun dev
   ```

2. **Compare the handlers.** The two apps share identical UI, lib and config, so the route handlers under `app/api` are the only place to look. Still in `solution/`, run:

   ```bash
   diff -ru ../starter/app/api app/api
   ```

3. **Find the file for your problem.** Suppose chat messages or tool confirmations are not working in your starter app. Both depend on the Managed Agents `events.send` call, which the solution uses in two separate routes. The steer route, `app/api/steer/[id]/route.ts`, sends `user.message` and `user.define_outcome` events. The confirm route, `app/api/confirm/[id]/route.ts`, sends `user.tool_confirmation` events, which confirm gated tool calls, meaning calls that wait for the user's confirmation.

4. **Read that part of the diff.** A problem with sending a message or defining an outcome points you to the steer route's changes, and a problem with confirming a tool call points you to the confirm route's changes.